A dashboard figure differs from Stripe or from the spreadsheet, two reports give different answers, a total comes out too high, or rows have gone missing. Tracing problems like these to a cause, such as a join that repeats rows, within a few queries is the subject of the supersql-check-numbers skill in the Supersql plugin on the Claude marketplace.